**Letting the agent read a site also lets its scripts in**

A board-exam quiz builder needs its agent to look things up on one reference website, and every lookup returns nothing. The agent's Claude Managed Agents cloud environment (beta, header `managed-agents-2026-04-01`), its sandbox configuration, uses `limited` networking with no hosts listed.

In this mode `allowed_hosts` also governs the `web_fetch` and `web_search` tools. When the list is empty, no call returns a page or a search result, and `allow_package_managers` and `allow_mcp_servers` add no hosts for these tools. The fix in Python is to list the site:

```python
environment = client.beta.environments.create(
    name="quiz-research",
    config={
        "type": "cloud",
        "networking": {"type": "limited", "allowed_hosts": ["www.example.com"]},
    },
)
```

One consequence comes with it: a host added for the web tools is open to the sandbox as well.